A data analyst wanted Claude Code to keep away from a hand-tuned configuration file. She added a check that objects after each edit. The check does object, yet the file is already overwritten by then.

Her check is a `PostToolUse` hook. Hooks are commands that Claude Code runs at set points in its lifecycle, and `PostToolUse` comes after a tool call. Such a hook can't undo an action, because the tool has already executed when the hook runs. It suits follow-up work, such as formatting a file that was just edited or sending the event to an audit service.

To stop the edit from happening, she needs a `PreToolUse` hook, which can deny the tool call. A hook that returns `permissionDecision: "deny"` blocks the tool, and a matcher of `Edit|Write` targets those two editing tools.